To get a tag onto new work after a claude.ai project moves from classic to the new projects experience, aim the request at the project where that work now runs. The old classic ID is a trap here: the project tag endpoints (beta) accept it, yet a tag set with it after the upgrade remains on the archived classic project only. The right value to send is the upgraded project's ID.